`search_laws_and_rules` is a tool in the Descrybe Connector, which comes with the Descrybe Legal Engine plugin in the Claude marketplace. The plugin's listing states that the connector can search statutes and regulations. Its reach therefore extends beyond case law, which the connector can also search, by legal concept or by exact wording, as part of its research tools for U.S. primary law.